Dr. Anjali Rao runs a chemistry lab. Her postdocs want AI training aimed at researchers, and her lab manager wants guidance on people and AI agents working together.

Claude Academy has a course for each request in its "Become AI fluent" group, and both are marked beta. "AI Fluency for Scientists (beta)" has 40 lessons and a listed time of 3 hr; it shows no quiz and no completion badge. "Building effective human-agent teams (beta)" is much shorter, with 5 lessons and 1 quiz in 45 min, and it does offer a completion badge. Dr. Rao can send the postdocs to the first and the lab manager to the second at academy.claude.com/courses, noting that only the human-agent teams course lists a badge.